A data engineer has just started his tunnel containers, searches the logs right away, and gets nothing back. He suspects the setup is broken, but an empty first result does not show that.

The `/create-docker-mcp-tunnel` command in the mcp-tunnels plugin starts and verifies a Docker MCP tunnel this way, where `$DIR` is the deployment directory:

```bash
cd "$DIR" && docker compose up -d
sleep 5
docker compose logs mcp-proxy | grep -i "route configured"
docker compose logs cloudflared | grep -i "Registered tunnel connection"
```

The logs of mcp-proxy, Anthropic's routing proxy, should show one `route configured` line per route. The logs of cloudflared, the tunnel agent, should show four `Registered tunnel connection` lines. The containers take a few seconds, so he reruns the greps when they come back empty. If they stay empty, the command's troubleshooting table is the next stop.